**Q: I've run plenty of disputes and like a firm tone in demand letters. I take it I set that as a default during litigation-legal setup?**

You don't. The `/cold-start-interview` skill in Anthropic's claude-for-legal litigation-legal plugin does not ask about demand-letter posture, meaning tone, time limits, marking and signer. Posture is set per matter rather than per practice, and `/litigation-legal:demand-intake` and `/litigation-legal:demand-draft` ask for it when they need it. The skill's reasoning is that those calls depend on the relationship, the amount and whether litigation is likely, so a practice-level default tends to mis-calibrate the specific letter. On the in-house path, setup does record insurance-tender timing and the materiality threshold for matter creation.